**Q: Our CI job uploads the plugin marketplace zip to the Claude API validator and goes green on HTTP 200. So a 200 means it passed?**

It doesn't. Validate Plugin Marketplace Archive (`POST /v1/organizations/plugin_marketplaces/validate_archive`) can answer HTTP 200 with `"valid": false` in the body. Even an archive that can't be read as a marketplace is reported this way instead of being refused.

Have the job check the `valid` field. It is true when `marketplace.json` is well-formed and no plugin would be skipped by a synchronization into claude.ai, and warnings never make it false. When it's false, look at `manifest_error` and `plugin_errors` for the cause. This Plugins API endpoint is open to Claude Enterprise organizations only, not to Claude Platform (Claude Console) organizations or those with HIPAA readiness enabled.